**What EFS costs**

Anthropic's price for Enterprise Frontier Safeguards (EFS, beta) on Claude Platform on AWS is nothing. Your cloud provider does bill you, for storage, reads, writes, and key operations, plus network transfer where it applies. Transfer costs can be affected by the fact that Anthropic reads and writes your bucket from its own regions.